A grant-writing assistant for nonprofits lets each organization pick its model from a dropdown: claude-sonnet-4-6, claude-sonnet-5-6, claude-opus-4-7 or claude-opus-5-5. The developer wants one way to see every request in the company's monitoring and worries that some dropdown choices won't be covered.

All four are covered by OpenTelemetry tracing in the Anthropic SDK, a stable feature that emits a span for each request the SDK sends. Its supported Opus and Sonnet models are:

- **Opus:** claude-opus-5-6, claude-opus-5-5, claude-opus-5, claude-opus-4-8, claude-opus-4-7, claude-opus-4-6 and claude-opus-4-5-20251101
- **Sonnet:** claude-sonnet-5-6, claude-sonnet-5-5, claude-sonnet-5 and claude-sonnet-4-6

Certain Fable, Mythos and Haiku models are supported as well. The developer upgrades to the latest Anthropic SDK and registers a tracer provider, the object that creates spans, before the first call to be traced. New dropdown entries can be checked against the list above.